Claude Opus 5 is the observed example of a model whose thinking blocks carry no conversation record on the Claude API. The record is what the preserved-thinking prefix check compares, so giving such a model its own `system` prompt or tool set passes when another model reads its blocks. One more case passes as well: when the current model cannot read the other model's blocks at all, those blocks are never prefix-checked, and a per-model prompt or tool set causes no prefix break on them.